Tomasz maintains build scripts on a Windows laptop. Claude Code kept defaulting to Bash, did not find his Microsoft Store copy of PowerShell, and failed to copy a very long block of output.

Claude Code 2.1.126 addressed all three on Windows. When the PowerShell tool is enabled, Claude now treats PowerShell as the primary shell instead of defaulting to Bash. PowerShell 7 is now detected when it was installed via the Microsoft Store, via MSI without PATH, or as a `.NET global tool`.

The copy failure was fixed alongside another clipboard change. Clipboard writes no longer expose copied content in process command-line arguments visible to EDR/SIEM telemetry, and that change also fixed selections over 22KB not reaching the clipboard. Tomasz needs 2.1.126 or later, with the PowerShell tool enabled for the shell change.